**Do server tools change how I redeem a fallback credit token?**

*Agent with server tools enabled, Claude API. Terse answer is fine.*

They do, if they ran before the refusal. Fallback credit (beta, header `fallback-credit-2026-07-01`) has two retry forms: resending the original body with the token, or continuing the partial response by appending the refusal's assistant content. Once server tools have run, the token must be redeemed by continuing:

```text
fallback_credit_token: this token must be redeemed by continuing the partial response (append the assistant content from the refusal)
```

One combination has no working form. When server tools ran and the request also set an output format or forced a tool, both forms are rejected and the token can't be redeemed, so discard it.